A team that wants identical permissions, hooks, and plugin settings in Claude Code for every clone of a repository puts them in one file and checks it into git. That file is `.claude/settings.json`, located in the project's `.claude` folder. Committing it does not make everything active at once: some entries wait for each teammate to trust the folder first, and a small number of keys are never honored from a file in a repository.